`commands/` is a legacy directory of single-file `.md` slash commands that older plugins may include. The format still works in Claude Cowork, but Anthropic's create-cowork-plugin skill says new plugins should use `skills/*/SKILL.md`. It gives two reasons: the Cowork UI presents both as a single "Skills" concept, and the skills format supports progressive disclosure via `references/`. The skill tells Claude not to create `commands/` unless the user explicitly needs the legacy single-file format.